`kubectl logs` is how you read the server log when risk detection misbehaves on a self-hosted Claude Managed Agents server deployed on Kubernetes. The full command is:

```bash
kubectl -n cma-server logs -l anthropic.com/role=server --tail=-1 --prefix
```

A Docker Compose deployment has its own equivalent:

```bash
docker compose logs migrate cma-server
```

Whichever platform you use, the order of steps matters: search the log first, and restart the server only afterward. This applies whether risk detection checks don't run, checks don't finish, or emails don't arrive.